**Who can script Claude Tag configuration**

Access depends on the kind of organization: managing Claude Tag through an API is open to Claude Enterprise organizations and to no others. An eligible team should also know that the feature is still in beta. What the team calls is the Claude Tag API, and the beta header that belongs to it has the value `experimental-claude-tag-2026-10-21`.